Interrogating the plan is a step in Claude Academy's AI-native SDLC playbook that follows Claude's draft of an implementation plan in Claude Code plan mode. The engineer asks what the change could break, which step is most risky, and what other options Claude chose not to do. Iteration continues until an engineer who has never seen the conversation could implement the change from the plan alone. Once the plan is solid, implementation is often a single pass.